Marta builds a booking site for a chain of yoga studios, and she is tired of juggling an editor, a browser, a review step and a pull request page just to ship one change. She wants to know whether a single tool can carry her from first line to merge.

On February 20, 2026, Anthropic announced updates to Claude Code on desktop aimed at that problem. They let users preview running apps, auto-review code, auto-fix and merge pull requests (PRs), and switch between desktop, mobile and the command-line interface (CLI). Anthropic said the updates help close the development loop, so that a developer can go from writing code to merging PRs in one place. The company's stated aim was for users to spend less time on the toil around code and more time on the parts they enjoy.